Connect token revocation for an MCP tunnel in Claude Enterprise works in two stages. A connect token is the credential that a cluster or host uses to connect to the tunnel. Once an Owner revokes it, the token can't be used to open any new connection. Connections that the token opened earlier aren't cut at that moment. In normal conditions they end within about 5 minutes, and during an outage of Anthropic's token check they end within 1 hour. Each cluster or host that uses the revoked token stays disconnected until it gets a new one.